`validate_document(doc, schema, context_schema)` is the static checker in the Claude Cookbook guide "Content policy enforcement with Claude" (published August 13, 2026), a Python notebook in which Claude compiles a written policy into JSON rules. It inspects a ruleset against the extraction schema and the placement-context schema, then returns problems keyed by rule id. It catches three kinds of error: invented fields such as the misspelled `creative_has_disclamer`, values outside an enum such as `"liquor"` for `ad_category`, and context keys such as `state` placed inside a rule's `when` condition.

```python
problems = validate_document(doc, schema, context_schema)
if not problems:
    return doc, attempts
```